**Can a slow MCP call be left running in the background?**

Not as an async call. A developer using async tools on the Claude Messages API might hope to treat a slow call to an MCP server the same way, letting it run and collecting a late result. Calls made through the MCP connector can't be async, and that restriction also covers server tools and programmatic tool calling. All three features remain usable, with limits, in a conversation that has async tools.